**Q: Our NCR has no measurements on it at all. What happens to the SPC drift check in Claude for Manufacturing's root-cause-capa skill?**

It is skipped, with the reason stated. The SPC (statistical process control) drift check needs measured values, because it plots a characteristic against computed control limits. Two conditions on the NCR (nonconformance report) rule it out: the report has no measurements, or it carries this flag:

```
is_subjective: true
```

In either case the skill tells Claude to skip the check and say why. It does not allow a qualitative impression to be substituted for the missing calculation. The skill also has checks that could not run reported separately from checks that ran and came back clean.